A marketing specialist who recently moved to an advisory firm wrote a slide headline that contains "don't" and "won't" and ends with an exclamation point. A colleague tells her that the headline will not pass review, and she asks which rules apply.

Both points appear under language patterns to avoid in the IB Terminology Reference, a file of the ib-check-deck skill in the pitch-agent plugin of Anthropic's anthropics/financial-services repository. IB means investment banking. Contractions are to be written out, so "don't" becomes "do not" and "won't" becomes "will not". Exclamation points are described as generally inappropriate for IB materials. To fix the headline, she spells out the two contractions in full and drops the exclamation point.